**The chain check and its two failure kinds**

The chain check in the Claude API's preserved thinking feature looks at the sequence of replayed `thinking` blocks. It fails with `predecessor_missing` or `predecessor_reordered` when a block is removed from the middle or moved while the rest of the prefix is intact. The diagnosis header reads:

```
kind=predecessor_missing; pattern=not_applicable
```

Keep a contiguous window of the original blocks by dropping only from the front or the back. A forced strip must be deterministic and recorded so that it replays identically.